Priya runs a small bike-rental company with a cloud booking API, and she wants Claude to look up reservations through it. Her developer asks where to begin without designing everything from a blank file.

Anthropic's mcp-server-dev plugin, in the anthropics/claude-plugins-official GitHub repository, has a starting point. Its `build-mcp-server` skill ships a reference file, `remote-http-scaffold.md`, containing minimal working remote MCP servers that use the streamable-HTTP transport. An MCP server exposes tools that Claude can call, and the plugin's README names remote streamable-HTTP as the default recommendation for anything wrapping a cloud API.

The file covers two recommended frameworks: the TypeScript SDK, `@modelcontextprotocol/sdk`, and FastMCP 3.x for Python. Its advice is "Start here, then add tools." Priya's developer can pick whichever language suits the team, get the minimal server running, and only then add reservation tools.